**Scientific Problem Selection skill**

Scientific Problem Selection is a skill in Anthropic's Bio-Research plugin that offers a systematic framework for choosing research problems. It is based on Fischbach & Walsh's framework and includes 9 skills, which cover ideation, risk assessment, optimization, decision trees, adversity planning and synthesis. Researchers use it to pitch a new idea, troubleshoot a stuck project or evaluate strategic decisions.